**A type-only `clear_tool_uses_20250919` edit alongside memory**

`clear_tool_uses_20250919`, the tool result clearing strategy of context editing on the Claude API, can be passed with nothing but its type. For it to work with the memory tool, the same request has to enable both and carry the `context-management-2025-06-27` beta. In Python:

```python
client = anthropic.Anthropic()

response = client.beta.messages.create(
    model="claude-opus-5-6",
    max_tokens=4096,
    messages=[{"role": "user", "content": "Hello"}],
    tools=[{"type": "memory_20250818", "name": "memory"}],
    betas=["context-management-2025-06-27"],
    context_management={"edits": [{"type": "clear_tool_uses_20250919"}]},
)
```

On Claude Opus 5.6, used here, the API sends no warning ahead of clearing, so test whether Claude saves what it needs in time.